A synthesizer manufacturer's developer is adding a scheduled job that reports when Claude's access in the engineering Slack channels no longer matches what the setup scripts granted. He needs to decide what the job should compare.

Claude's access comes from Claude Tag Bundles, which give it things such as repositories. For each Bundle, the pipeline (scripts or Terraform configuration that call the Claude Tag API) compares four things with what it set:

- repositories
- plugins
- credentials
- domains

The check is worth running even with Claude Tag read-only mode on. That organization setting makes claude.ai and Slack refuse most manual changes, but it allows some Bundle changes, such as editing what a Bundle holds. The comparison catches some of those allowed changes, not all of them. The Claude Tag API is in beta and restricted to Claude Enterprise organizations.